**Scope of `ant apply`**

`ant apply` syncs agents, environments, skills, memory stores, vaults and deployments for Claude Managed Agents from files in a repository. Three things fall outside it: credentials, uploaded files and sessions. The Anthropic CLI reaches those through other subcommands, namely `ant beta:vaults:credentials create`, `ant files upload` and `ant beta:sessions create`, and sessions are typically driven from application code through an SDK.